**Q: I put "only celsius or fahrenheit" in my Claude API tool's description text. Is there a way to express that in the definition's structure too?**

Yes, with `enum` inside `input_schema`, the JSON Schema object that defines the tool's parameters. An `enum` limits a property to the values you list. A separate keyword, the `required` array, names the parameters that are mandatory, and anything left off it is optional. In this `get_weather` tool, `location` is mandatory, `unit` is optional but restricted to two values, and each property has its own `description`:

```json
{
  "name": "get_weather",
  "description": "Get the current weather in a given location",
  "input_schema": {
    "type": "object",
    "properties": {
      "location": {
        "type": "string",
        "description": "The city and state, e.g. San Francisco, CA"
      },
      "unit": {
        "type": "string",
        "enum": ["celsius", "fahrenheit"],
        "description": "The unit of temperature, either 'celsius' or 'fahrenheit'"
      }
    },
    "required": ["location"]
  }
}
```